Lucia contributes to the rebuild of the Model Context Protocol (MCP) inspection tool and thinks a small addition to the protocol itself would make inspection easier. Everyone on the weekly call likes the idea, and she assumes their agreement settles it.

Agreement inside the MCP Inspector V2 Working Group (WG) is only the first step for a spec change. An additive spec change needs WG consensus followed by Core Maintainer approval. A breaking or fundamental spec change needs WG consensus, Core Maintainer approval and also wider review. Lucia's addition therefore goes to the Core Maintainers next, and it would face wider review as well if it turned out to be breaking or fundamental. Scope expansion, meaning the group taking on work beyond its charter, also requires Core Maintainer approval. Technical design within scope differs: WG consensus decides it.